**Protecting stakeholder trust in reported numbers**

Funders, donors and board members trust a nonprofit partly because its figures are correct. For that reason, an impact report drafted by Claude should not go out until its critical metrics have been compared with the original records, such as attendance sheets, assessment results and financial data. This holds even though Claude is very good at shaping data into a persuasive story. The practice is to verify information against source records every time, before the report reaches funders or other stakeholders.